**Q: I'm about to run the audit from Anthropic's single-agent-loop-kit on our support bot. Does Claude only catalog the agents, or does it actually look inside their prompts?**

It reads them. The kit's skill helps move a system of a router and subagents toward one agent loop, and Step 0, the audit, tells Claude to go through every agent's prompt, including the router's. The purpose is to note what the later fold step will need. Folding means turning a subagent into a skill, tools, or both, inside the main agent. Claude writes what it finds in the "Prompt notes" part of the plan, `single-loop/PLAN.md`. No code changes during the audit, so reading the prompts produces notes only.